Before adding uploads to a tabletop-game rules helper, a developer wants to know whether the new path will show up in his records of Anthropic staff views as his live Claude Messages API calls do. The design uses the Files API for rulebooks and the Message Batches API for overnight indexing.

Neither path would appear. Access Transparency, which records human views for eligible customers, covers the same APIs and features that zero data retention (ZDR) covers. The Files API, the Message Batches API and Anthropic-hosted stateful applications are outside ZDR, so they get no Access Transparency records.

For any other feature he considers, the place to look is the feature eligibility table in Anthropic's data retention guide, which marks the qualifying APIs and features as ZDR eligible.